Running a Zoom integration headless on Linux takes an extra component for some features, namely Xvfb, the X virtual framebuffer. Developers on Linux also have less room to customize the UI than they do on other platforms. Both limitations are listed among the platform-specific notes in "Known Limitations & Quirks", part of the partner-built Zoom plugin for Claude in Anthropic's knowledge-work-plugins GitHub repository.